Four stopping rules bound an eval-driven search that lowers a Claude app's cost at equal-or-better quality. The prompt rule ends editing after two consecutive variants fail to beat the incumbent (current best) beyond the eval's noise band, with a cap of ~3-4 rounds per model. The effort rule stops cuts inside that same noise band. The model×effort walk stops itself when no unprobed model-and-effort cell projects under the incumbent's cost and the extension trigger is quiet. The overall rule ships on a passing joint confirm, the final run, and otherwise honestly reports the best gated configuration.